# Decision guide: which URL and credentials for a Message Batch?

The Message Batches API processes many Messages API requests at once. Documented curl examples exist for three platforms: the Claude API, Claude Platform on AWS, and Google Cloud (Anthropic managed). The platform you use decides the address and the authentication.

**Shared by all three examples.** The header `anthropic-version: 2026-10-21` is identical, and so is the JSON body, a `requests` array whose entries each carry a `custom_id` and a `params` object with `model`, `max_tokens` and `messages`.

**If you call the Claude API directly,** post to `https://api.anthropic.com/v1/messages/batches` with `Authorization: Bearer $ANTHROPIC_API_KEY`.

**If you use Claude Platform on AWS,** the region is part of the hostname and the workspace ID travels in a header. Authentication is AWS SigV4 request signing, built from your AWS access key, secret key and session token:

```bash
https://aws-external-anthropic.$AWS_REGION.api.aws/v1/messages/batches

--aws-sigv4 "aws:amz:$AWS_REGION:aws-external-anthropic"
--user "$AWS_ACCESS_KEY_ID:$AWS_SECRET_ACCESS_KEY"
-H "x-amz-security-token: $AWS_SESSION_TOKEN"
-H "anthropic-workspace-id: $ANTHROPIC_AWS_WORKSPACE_ID"
```

**If you use Google Cloud (Anthropic managed),** the project and the workspace ID both sit in the URL path. The bearer token is a Google application-default access token printed by `gcloud`:

```bash
https://claude.googleapis.com/v1/projects/$ANTHROPIC_GOOGLE_CLOUD_PROJECT/locations/global/workspaces/$ANTHROPIC_GOOGLE_CLOUD_WORKSPACE_ID/invoke/v1/messages/batches

-H "Authorization: Bearer $(gcloud auth application-default print-access-token)"
```

| Platform | Workspace ID in the example | Credential |
|---|---|---|
| Claude API | not sent | API key as bearer token |
| Claude Platform on AWS | `anthropic-workspace-id` header | SigV4 signature |
| Google Cloud (Anthropic managed) | URL path | application-default access token |